Amara, a backend developer, wants to hand a payments fix to Claude and let it run remotely. Her code lives on the company's self-hosted GitHub, and she is hunting for a place to type the server's address.

There is nothing to type. A Claude Code cloud session works with GitHub Enterprise Server (GHES) on Team and Enterprise plans once an Owner has connected the instance. Claude Code reads the GHES hostname from the git remote in the working directory and routes the session through the organization's configured instance. Amara clones the repository, substituting her own hostname and repository path, and starts the session from inside it:

```bash
git clone git@github.example.com:platform/api-service.git
cd api-service
claude --cloud "Add retry logic to the payment webhook handler"
```